Battery discharge tests at an e-bike workshop often outlast the assistant's pause. When the timer expires with nothing to report, the developer's code sends back an empty-sounding "done", which says nothing about what happened.

For async tools on the Claude Messages API, Anthropic recommends two wordings when the message that answers a `wait` call has no late result, meaning no further `tool_result` for an earlier call:

- A call is still running: `No news. The wait ended after {seconds} seconds.`
- No call is running: `No call is running.`

`{seconds}` is the number of whole seconds that the application held the `wait` call, that is, left it unanswered. If the call wasn't held, it's `0`. After a five-minute hold with a test still going, the answer is:

```json
{ "type": "tool_result", "tool_use_id": "toolu_02", "content": "No news. The wait ended after 300 seconds." }
```

The API doesn't check this text. It tells Claude how the wait ended.